**My understanding is that the initiating-coverage model runs three cases rather than a single forecast. Have I got that right?**

You have. Step 8 of Task 2 (Financial Modeling) in the initiating-coverage skill, which ships in the equity-research plugin of Anthropic's anthropics/financial-services repository, tells Claude to build a Scenarios tab with three scenarios that use different assumptions. They are named Bull, Base and Bear. The tab has three parts: a scenario assumptions table showing what differs between the cases, a scenario output table showing the results each case produces, and a documented rationale for each of the three. Scenarios is one of the six essential tabs of the Excel model.